Felix, a site reliability engineer at a streaming service, cannot get sign-in to the Claude apps gateway working even though the issuer, client ID and secret are all correct. Inspecting a token header, he sees that his identity provider (IdP) signs with ES256.

The gateway expects the id_token, the signed identity token returned at sign-in, to use `RS256` by default. For a provider that signs differently, the expected algorithm is declared in the optional `id_token_signed_response_alg` field of the `oidc` block in `gateway.yaml`. It is meant for IdPs that sign with ES256, PS256, or EdDSA.

```yaml
oidc:
  id_token_signed_response_alg: ES256
```

The gateway reads its configuration once at startup, so Felix restarts it to apply the change. Providers that sign with RS256 need no entry.